When the `/commercial-legal:review` command in Anthropic's commercial-legal plugin detects a SaaS or subscription agreement, it loads a reference skill written for that kind of contract. A user doesn't invoke this skill by name, because it is marked `user-invocable: false`. The skill is saas-msa-review, kept in the claude-for-legal GitHub repository.